Ten minutes is the point at which a piece of JavaScript written by Claude stops in a Claude Code session, if that code is unable to run in the background. In the same situation, the user has to wait until the code is done. These constraints come with Code Mode, the experimental, off-by-default Claude Code feature under which Claude makes several tool calls in one step by writing code that Claude Code then runs.